Amara's nightly cleanup job paged her at dawn. It had asked to drop Claude's data for a retired Slack channel, lost the connection before reading the reply, tried again and got a "not found" response, which it logged as a failure.

That response is expected if the first call went through. With the Claude API's beta Remove Slack Channel endpoint for Claude Tag, `DELETE /v1/organizations/claude_tag/slack_channels/{id}`, the channel's `slch_` identifier returns 404 as soon as the request returns, so a repeated removal of the same identifier returns 404. Amara can have the job stop retrying at that point. The 404 does not show that all data is already gone: settings and Bundle Targets are deleted at once, while sessions, transcripts, memory, routines and published artifacts are deleted afterward in the background.